To illustrate the Model Context Protocol (MCP), an open standard that connects AI assistants to external systems, Anthropic's "Skills explained" guide uses the example of a company's Google Drive. Once Claude is connected to the Drive through MCP, the guide says, it can search documents, read files and reference internal knowledge without manual uploads. The connection persists and updates automatically.